**Where do I switch Claude Code to the stable channel? And that can only move me forward, right?**

You have two places to set it. Inside Claude Code, open `/config` and change **Auto-update channel**. Or add the `autoUpdatesChannel` key to your settings.json:

```json
{
  "autoUpdatesChannel": "stable"
}
```

The second part of your question is mistaken, though. The stable channel typically serves a version about one week old, so a native installation can be moved down to a version older than the one you're running now. If you don't want that downgrade, also set `minimumVersion` to your current version, which makes updates refuse anything below it.